Low-resolution video that never reaches HD in the Zoom Meeting SDK for Web is fixed by serving two headers, `Cross-Origin-Opener-Policy: same-origin` and `Cross-Origin-Embedder-Policy: require-corp`, abbreviated COOP and COEP. A developer can diagnose the problem by logging `window.crossOriginIsolated` and the result of `typeof SharedArrayBuffer === 'function'`. The troubleshooting guide of the partner-built Zoom plugin in anthropics/knowledge-work-plugins gives the underlying cause as the unavailability of SharedArrayBuffer.